A customer who keeps zero data retention (ZDR) depends on an eligibility mark, the same one that covers Enterprise Frontier Safeguards (EFS), and deletion of their profile takes that mark away. A platform on Claude Platform therefore moves such a customer to a new, approved profile first. Replacements like this must fit within the limit on changes, and the default for any customer still being served is an unchanged user profile.